**Reaching Claude Code from pipelines, chat, and the browser**

Some development work happens outside an editor or terminal: a pull request awaits review in a pipeline, a bug report arrives in team chat, or a live web application misbehaves in a browser. For such cases, Anthropic's coding tool Claude Code offers CI/CD, chat, and browser integrations. These come in addition to the places where it runs directly, known as surfaces, which are the Terminal, VS Code, JetBrains, Desktop, and Web.